**`/setup-bedrock`**

`/setup-bedrock` is the Claude Code command that opens the Amazon Bedrock setup wizard. Use it when you are already signed in, so that running `claude` shows the chat prompt instead of the login prompt. Claude Code hides the command from the command menu until `CLAUDE_CODE_USE_BEDROCK=1` is set. Until then, type the command in full:

```
/setup-bedrock
```